**`version` left unset: skills and deployments differ**

`version` is optional in two places of the Anthropic Terraform provider, and omitting it gives opposite results. In an agent's `skills` argument, a skill listed without it resolves to the skill's latest version. In the `agent` argument of an `anthropic_beta_deployment`, omission means that the deployment stays on the version it has when the agent gets a new one:

```hcl
agent = { agent = { id = anthropic_beta_agent.reporter.id } }
```

A deployment written like this doesn't follow later changes to the reporter agent.